**Q: My guess is that Thomson Reuters just points Claude at a tax question and trusts whatever comes back. Is that how it works?**

No. Anthropic's case study on Thomson Reuters describes a more structured setup. With Claude, the company built a comprehensive Retrieval-Augmented Generation (RAG) architecture for tax and legal analysis; RAG means that relevant material is retrieved and given to the model to inform its answer. Thomson Reuters processes complex contracts and tax documents on AWS Global Cloud Infrastructure, which the case study calls secure, extensive, and reliable. Accuracy is maintained through expert validation.